Illustrators at a greeting-card company ask for bigger Claude Enterprise allowances before the holidays, and a manager wants a small panel showing each ask beside the person's current cap, with yes and no buttons.

The Spend Limits API backs such a panel through two Enterprise Admin API key scopes. `read:spend_limits` reads members' increase requests and the spend limit that applies to each member, which fills the display. `write:spend_limits` approves or denies increase requests, which powers the buttons. It also sets or clears per-user spend limits, so the panel can reset an illustrator's cap in January.

The developer needs both scopes on the key, because the write scope doesn't cover read endpoints. The audit scope `read:org_audit` is no substitute, since it doesn't cover the Spend Limits API. Selecting these scopes is up to the primary owner.